**Q: I figured the MCP server remembers how far my webhook subscription got. So what is the `cursor` param in `events/subscribe` for?**

The client owns that position. Under the Model Context Protocol (MCP) Events extension (SEP-3415, created 2026-10-05, status Final), the server does not persist a cursor position per subscription across restarts, so the request `cursor` is how you tell it where to begin delivery.

The cursor is an opaque, server-defined position marker, and the parameter takes two kinds of value:

- `null` means "start from now".
- A non-null value requests replay from that position. It is honored when the event type is backed by a durable upstream.

Persist the cursors that the server sends you, because they are your replay point after a server restart.